An on-call engineer, Sam, copies monitoring alerts out of a Slack channel and pastes them into a DM with Claude to ask what they mean.

The copying is unnecessary in a channel Claude belongs to. Claude Tag reads messages from bots and integrations as context, so when a person asks about an alert, Claude can answer from it. To have Claude act on the alert, Sam mentions it in the channel or in the alert's thread:

```text
@Claude triage this
```

Without a mention, Claude doesn't reply to a bot's post. If Sam would rather not tag it alert by alert, a routine fits: a routine is work Claude does on a schedule instead of in reply to a message, and one can check the channel and post what needs attention.